Claude Code's built-in safety check is a temporary reviewer of Claude's actions in Auto mode, the mode in which actions judged risky are blocked. Its end date is February 16, 2027, at 10 AM Pacific Time, which is 18:00 UTC. The cutoff applies to all organizations and covers Code sessions, tasks, and scheduled tasks in Claude Desktop.